Running ES|QL queries against data in an Elastic Cloud Serverless project is something a user can do through Claude, and two tool names refer to ES|QL directly. One carries the verb "generate" (`platform_core_generate_esql`), and the other carries the verb "execute" (`platform_core_execute_esql`). The pair appears in the tool list of Elastic Cloud Serverless, a plugin in the Claude marketplace.